**Q: Zero installed plugins load in Claude Code. Not just one mod, all of them. Cause?**

Check how you launched the session. When no installed plugin loads at all, Claude Code was started with the `--safe-mode` flag:

```bash
claude --safe-mode
```

Start Claude Code again without that flag:

```bash
claude
```

The scope of the symptom helps separate this from other problems. Some settings stop a mod while leaving the rest of its plugin working, and a code error produces a line naming the one mod that failed. With `--safe-mode`, no installed plugin loads in the session.